Dividing spending among departments and keeping it under control is a task that public sector administrators can carry out in Anthropic's government desktop product. Usage can be followed at two levels, per user and per model, and administrators can also set defaults. These administrative features belong to Claude for Government Desktop, where Claude Code and Claude Cowork entered public beta according to an announcement dated July 7, 2026.